Enabling Microsoft sign-in for a company's email domains is something that the company requests from its account team or from Claude support. Anthropic's changelog entry of October 5, 2026 gives this request as the way to begin. It is the starting step for rolling out Claude for Intune, the separate Claude app for organizations that manage iPhones and iPads with Microsoft Intune.